**Q: If our legal research tool finds almost nothing on a state advertising rule, the marketing-claims-review skill just switches to web search automatically, yes?**

No. The marketing-claims-review skill in the product-legal plugin of Anthropic's claude-for-legal repository has a "no silent supplement" rule. When the configured legal research tool returns few or no results for a standard, Claude is told to report what was found and stop, without filling the gap from web search or model knowledge unless it asks first. It presents four options: broaden the search query, try a different research tool, search the web with results tagged `[web search — verify]` and checked against the issuing authority before relying on them, or flag the standard as unverified and stop. A lawyer decides whether to accept lower-confidence sources.